# Briefing: the Corporate Counsel Plugin for a private company's general counsel

**Recommended modules.** For a general counsel (GC) at a private company, the README of the Corporate Counsel Plugin (`corporate-legal`, in Anthropic's claude-for-legal repository) lists M&A, Board & Secretary, and Entity Management. Its other pairings are M&A alone for in-house M&A counsel, Board & Secretary alone for a corporate or assistant secretary, and M&A with Public Company and Board & Secretary for a public-company GC. Legal ops staff and solo GCs combine whichever modules apply.

**Setup.** Modules are chosen on first run with `/corporate-legal:cold-start-interview`. After selection, each active area gets a short targeted interview. The resulting practice profile holds only the relevant sections and is stored in `~/.claude/plugins/config/claude-for-legal/corporate-legal/CLAUDE.md`, where it survives updates to the plugin.

**Board work.** Board & Secretary supplies two skills. With board-minutes, meetings detected on the calendar become draft minutes in house format. With `/corporate-legal:written-consent`, the GC gets a unanimous written consent matched to precedent found in a consents repository, plus a signatory tracker. Major one-off actions trigger a scope warning.

**Entity work.** Entity Management centers on `/corporate-legal:entity-compliance`, a compliance calendar kept as a YAML tracker. It records filing deadlines by entity and by state and supports init, report, update, audit and export. The same skill performs a health audit, ingests CT Corp reports and exports to CSV.